**Keeping a plugin's files elsewhere and linking to them**

An administrator can store a plugin in another location and represent its folder with a link, because Claude Desktop on 3P follows a plugin folder that is a link. The real location, what it contains, and the folders holding it must then be restricted to administrators as well. Links behave differently one level down: those within a plugin that lead to somewhere outside that plugin are skipped. These are the symlink rules for the organization plugins directory, `org-plugins/`.